Four kinds of in-depth commentary have their own headings in an automated pull request review from anthropics/claude-cookbooks. Analysis of code patterns, readability and maintainability goes under Code Quality. Security considerations or concerns go under Security. Optional improvements that aren't blocking belong in Suggestions, while specific things done well belong in Positive Notes. Together these four subsections form the collapsible "Detailed Review" block in the template of the `review-pr-ci` command.